Data and text uploads are both supported by the code execution tool in the Claude API, which runs Claude's code in a sandboxed container. The data formats are CSV, Excel (.xlsx and .xls), JSON and XML. Text files are accepted too, with .txt, .md, .py and .js as examples of the supported extensions rather than a complete list.